**Timeline: the IRC's Claude dashboard pilot in Burkina Faso**

**2025: the pilot begins.** The International Rescue Committee (IRC), a nonprofit that delivers health care and humanitarian aid, deployed Claude Enterprise to frontline health staff and measurement specialists to try a new way of visualizing health data. It chose not to overhaul the data pipeline, and visualization was the only variable it changed. Burkina Faso served as one of the pilots, and Anthropic supported it with an in-kind license.

**During the pilot: the template is built.** The IRC used Claude to turn the Burkina Faso team's list of 15 core indicators into a customized visualization template, delivered as one HTML file. The resulting dashboards work offline and cover more than 15 core health and reproductive health indicators. Ministry of Health facilities went on collecting data exactly as before. The Burkina Faso pilot ran about six months from onboarding to active use.

**Since April 2025: a trend among young people.** The dashboard flagged that STI (sexually transmitted infection) consultations among under-18s at three health facilities had climbed to 88 per month from an average of 21, more than four times higher. After investigating, the health team attributed the increase to greater awareness of and access to its youth-friendly services, which confirmed that its modified outreach to youth was having a positive impact.

**February 2026: a respiratory spike.** Trend analysis across several months, which was impossible when data was reviewed one month at a time, caught an early spike in respiratory infections. The finding fed into the IRC's planning for staffing and supplies.

**After the pilot.** The nutrition and economic recovery teams have asked for the same approach, and the regional measurement advisor is planning to deploy dashboards to other countries in West and Central Africa.